**MCP app widgets: host page access and images**

MCP app widgets are interactive components that an MCP server serves and a host renders in a sandboxed iframe inline in the chat. The `build-mcp-app` skill in the `mcp-server-dev` plugin lists limits on what they can do. A widget has no access to the host page's DOM, its cookies or its storage. It also cannot load remote images reliably, and the skill's remedy is to inline images as `data:` URLs on the server side.